**Beta headers on Claude Platform, with MCP tunnels as an example**

Beta headers give a Claude API request access to experimental features and new model capabilities before those become part of the standard API. The `mcp-client-*` family is one case. MCP tunnels, the research preview feature that connects Claude Platform to private Model Context Protocol (MCP) servers, require `mcp-client-2026-11-21`, `mcp-client-2026-09-15` or `mcp-client-2025-11-20` on Messages API calls. The chosen value travels in the `anthropic-beta` header.